**`stop_reason` and the tool loop cap**

`stop_reason` is the field in a Claude response that says why Claude stopped. A Model Context Protocol (MCP) client that calls Claude should check it so that a cut-off or refused reply is not mistaken for a complete one. The value `max_tokens` marks a cut-off reply and `refusal` marks a declined one. Such a client should also cap its tool loop, the cycle of running tools and returning results, so that a query that never settles still returns. The TypeScript client in the "Build an MCP client" tutorial uses `MAX_TOOL_TURNS` as that cap.